**Q: Does each Azure hosting option have its own separate procedure for federating with the Claude API?**

No. Workload Identity Federation (WIF) with Microsoft Entra ID has the same four-step shape on every Azure platform:

1. **Audience:** Create one app registration in your Entra tenant that stands for the Claude API token audience.
2. **Platform identity:** Set up a managed identity on VMs, VM Scale Sets, App Service, Functions or Container Apps, or Entra Workload Identity on Azure Kubernetes Service (AKS).
3. **Anthropic side:** Register the tenant's Entra issuer, create a service account, and write a federation rule that matches the token's claims.
4. **Runtime:** Exchange the Entra-issued token at `POST /v1/oauth/token` for an Anthropic access token, then call Claude with it.

Step 2 is where your platform decides which identity type you set up.